# Following a Name and a URL Through a Managed Agent Definition

Two strings describe an MCP server to Claude Managed Agents (beta): a name and a URL. Tracing where each one appears in Go SDK code explains how the agent definition holds together.

```go
agent, err := client.Beta.Agents.New(ctx, anthropic.BetaAgentNewParams{
    Name:  "GitHub Assistant",
    Model: anthropic.BetaManagedAgentsModelConfigParams{ID: "claude-opus-5-6"},
    MCPServers: []anthropic.BetaManagedAgentsURLMCPServerParams{{
        Name: "github",
        URL:  "https://api.githubcopilot.com/mcp/",
    }},
    Tools: []anthropic.BetaAgentNewParamsToolUnion{
        {OfAgentToolset20260401: &anthropic.BetaManagedAgentsAgentToolset20260401Params{}},
        {OfMCPToolset: &anthropic.BetaManagedAgentsMCPToolsetParams{MCPServerName: "github"}},
    },
})
```

**The name appears twice.** It is introduced in `MCPServers`, where each `anthropic.BetaManagedAgentsURLMCPServerParams` pairs a `Name` with a `URL`. It returns in `Tools`, where the `OfMCPToolset` variant of `anthropic.BetaAgentNewParamsToolUnion` takes a pointer to `anthropic.BetaManagedAgentsMCPToolsetParams` and refers back to the server through `MCPServerName`. For GitHub, both places read `"github"`. That second mention is what adds the server's tools to the agent.

**The URL appears once in the agent.** `https://api.githubcopilot.com/mcp/` is written in the `MCPServers` declaration, and the toolset reaches it through the name. Authentication is absent from the declaration because it belongs in a vault, an object that contains credentials for MCP server URLs and is attached to a session.

**The first tool element mentions neither string.** `OfAgentToolset20260401` configures the agent toolset, and it is shown here with its settings omitted. It precedes the MCP element in the same slice, which shows that adding an MCP toolset does not displace the agent toolset.

To rename the server, edit `Name` and `MCPServerName` together. To point it at another address, edit `URL` in the declaration and leave the toolset entry as it is.